Samira's first ticket at a concert-venue company reads: "Make the stage-crew scheduling agent remember each touring band's load-in habits." The agent runs on Amazon Bedrock, and she isn't sure whose instructions to follow.

The ticket calls for a memory store, a beta feature of Claude Managed Agents that lets an agent carry preferences and domain context from one session to the next. On Amazon Bedrock, setup is done by following AWS's documentation. Memory store requests there use the `managed-agents-2026-04-01` beta header, and `agent-memory-2026-07-22` should not be sent.

Examples written for other platforms can mislead her in two ways. The Claude API, Claude Platform on AWS, and Claude Models on Google Cloud (Anthropic managed) use `agent-memory-2026-07-22` for memory store calls. Also, on Amazon Bedrock the agent reaches a store through memory tools that the service runs, not through a directory mounted in the sandbox.